**Can I script a lookup table from thinking budgets to effort levels?**

*We have dozens of call sites with different `budget_tokens` values from our Claude Opus 4.1 days. My plan: small budgets become `low`, big ones become `max`. Sound reasonable for Claude Opus 5.6?*

Skip the table. Claude Opus 5.6 rejects thinking budgets with a 400 error, so each one has to give way to an effort level, but the old number shouldn't decide which. Set the thinking type to `"adaptive"`, start each call site at `medium`, which is the default, and test several levels on the tasks that call site really handles. The five choices are `low`, `medium`, `high`, `xhigh` and `max`, set in Python like this:

```python
output_config={"effort": "medium"}
```